A number in Monday's sales digest was wrong, and the digest had been posted to the team's shared channel automatically by Claude. When the regional director asked who was responsible, nobody answered, since "the AI wrote it."

In an organization using Claude, automation does not shift ownership away from people. The digest came from a scheduled task, which is a saved prompt that Claude runs on a recurring cadence, and somebody at the company must own what it posts. The same holds when a champion, meaning a peer who drives Claude adoption in a department, publishes a skill (instructions for a specific task). The owner has to be able to explain the output, defend it, and fix it. The director's remedy is to name that person for the digest. Claude changes how the work is produced, while accountability remains with staff.